**We prototyped with the memory tool's reference implementation and now want to ship to many users. Does it already keep each person's memories separate?**

It doesn't. The reference implementations for the Claude API's memory tool have no built-in access control. Memory is a client-side tool that lets Claude keep files in a `/memories` directory across conversations, so deciding who can reach which files is up to your code.

For a multi-user system, add two things in your tool handlers: per-user memory directories, and authentication. In practice, the handler establishes who the user is and runs commands such as `view`, `create` or `delete` only against that user's directory. Build both pieces in before you ship, because the reference code won't supply either one.